An IT director at a relief organization with several hundred staff finds that the 150-seat ceiling of the Claude for Nonprofits Team plan is too low, and wants to know what the larger option adds. The Claude for Nonprofits Enterprise plan is meant for organizations operating at scale. It includes everything in the Team plan and adds more usage, although usage limits still apply. It also brings an enhanced context window and the Compliance API, which is for observability and monitoring. Identity administration gains System for Cross-domain Identity Management (SCIM), and the plan offers custom data retention controls. Organizations above 150 seats can get help from Anthropic's team, and its nonprofit sales team verifies Enterprise customers during the sales process.